**How to page through all Managed Agents sessions on Amazon Bedrock**

The beta List Sessions endpoint of the Claude API on Amazon Bedrock, `GET /anthropic/v1/sessions`, returns sessions in a `data` array, one page at a time. These steps collect the complete set.

1. **Pick a page size.** The `limit` query parameter caps the results per page. Leaving it out gives 100, and 100 is also the ceiling, so `limit` is only useful for asking for smaller pages.

2. **Pick a direction.** Results are sorted on `created_at`. Without an `order` parameter the newest sessions come first (`desc`). Send `order=asc` to start from the oldest.

3. **Send the first request.** The `anthropic-version` and `anthropic-beta` headers are optional on this endpoint.

```bash
curl "https://bedrock.$AWS_REGION.amazonaws.com/anthropic/v1/sessions?limit=25&order=asc" \
    -H 'anthropic-version: 2026-10-21' \
    -H 'anthropic-beta: managed-agents-2026-04-01' \
    --aws-sigv4 "aws:amz:$AWS_REGION:bedrock" \
    --user "$AWS_ACCESS_KEY_ID:$AWS_SECRET_ACCESS_KEY" \
    -H "x-amz-security-token: $AWS_SESSION_TOKEN"
```

4. **Read `next_page`.** This is a cursor, a string beginning with `page_` that marks a position in the results. It is opaque, so pass it back unchanged as the `page` query parameter instead of parsing or building one.

5. **Stop at the end.** The last page is signalled by a `next_page` that is either null or absent from the response. A loop has to treat both cases as the end.

To move in the other direction, for example behind a "previous" button, supply `prev_page` through the same `page` parameter. On the first page `prev_page` is null or omitted, which tells a client that there is nothing earlier to show.